A tool call in Claude Managed Agents that is waiting for your approval because its resolved policy always asks shows `"ask"` in the event's top-level `evaluated_permission`, with `evaluation` set to `{"type": "always_ask"}`. A call that ran because its resolved policy always permits it shows `"allow"` there, and its `evaluation` names `always_allow`:

```json
{ "evaluated_permission": "allow", "evaluation": { "type": "always_allow" } }
```

Custom tools differ in that your application executes them, so `"allow"` on `agent.custom_tool_use` does not report a completed run.